**Q: If I revoke an organization API key through the Claude API by mistake, I can just enable it again afterwards, can't I?**

No. Revocation is permanent. The Revoke API Key endpoint in the Claude API's beta organization API turns an API key off for good, and this can't be undone:

```
POST /v1/organizations/api_keys/{api_key_id}/revoke
```

The Enable API Key endpoint turns a *disabled* key back on, so it pairs with Disable API Key rather than with Revoke. When there is any chance you will need the key again, call `POST /v1/organizations/api_keys/{api_key_id}/disable` instead, which keeps the key off only until it's enabled again.